Unlike a terminal stop, `budget_reached` describes a pause. Claude Managed Agents puts this value in the `stop_reason.type` of a `session.status_idle` event when the session has hit its spend cap. The session is not terminal, but no event can resume it. A client has two choices: update the session's `budget` by changing it (typically raising it) or removing it, which resumes the session, or treat the session as done.